An IT administrator rolls a video app out to warehouse kiosks. Some report 4002, others 5002, and one reports 7001. He wants to know which numbers point at sound and which at the picture.

The app is built on the Zoom Video SDK for Windows, and its `ZoomVideoSDKErrors` enum defines these values:

```cpp
// Audio/Video errors
ZoomVideoSDKErrors_Session_Audio_Error = 4001,
ZoomVideoSDKErrors_Session_Audio_No_Microphone = 4002,
ZoomVideoSDKErrors_Session_Video_Error = 5001,
ZoomVideoSDKErrors_Session_Video_Device_Error = 5002,

ZoomVideoSDKErrors_Dont_Support_Multi_Stream_Video_User = 7001,
```

Codes 4001 and 4002 are audio errors, and 4002 names a missing microphone. Codes 5001 and 5002 are video errors, and 5002 names a video device error. The 7001 kiosk hit `Dont_Support_Multi_Stream_Video_User`, the last entry in the enum. The Windows API reference in the partner-built Zoom plugin lists all five.